An engineering lead, Kofi, is moving his team's code-fixing bot to a different Claude model. The bot's configuration contains a two-field declaration for file editing that a former colleague hard-coded, and Kofi wants to know whether it carries over unchanged.

It might not. That declaration is the schema stub for Claude's text editor tool, a `type` and `name` pair sent with Claude API requests, and the correct values depend on which Claude model is in use. Changing models is therefore a reason to check the stub again. The tool version strings for all model versions are listed at https://platform.claude.com/docs/en/agents-and-tools/tool-use/text-editor-tool. Kofi looks up the target model there, compares its version string with what the bot sends, and updates the `type` and `name` if they differ.